After a reviewer left blunt notes on his proposed change to a litigation skill, a paralegal who contributes in his spare time asked himself how he was supposed to respond, and what he could expect from others in return. The Code of Conduct of the anthropics/claude-for-legal repository, Anthropic's collection of reference agents, skills and data connectors for legal workflows, sets out five expected behaviors. Participants use welcoming and inclusive language. They respect differing viewpoints and experiences. They accept constructive criticism gracefully. They focus on what is best for the community and the project. They show empathy toward other community members. The third item tells the paralegal how to receive the review, and the other four describe the manner that he and the reviewer are both asked to keep as the conversation continues.